BoardWise is an MCP connector for Claude (an integration that links Claude to outside software) that Anthropic introduced as one of the public service connectors in its legal industry release. It guides licensed professionals who are facing state board matters. The connector helps them understand deadlines, navigate their situation, and draft structured response letters tailored to their jurisdiction.